The `anthropic_organization_user` data source, part of the Anthropic Terraform provider (public beta), takes two arguments, and its schema marks both as optional. `user_id` is a String that holds the ID of the User. `find_one_by` has the type Attributes, meaning that it holds a nested set of fields, in this case filters on the User's email and role.

```hcl
data "anthropic_organization_user" "example" {
  user_id = "<ID of the User>"
}
```